**Q: New to Claude here. Where's the button for a chat that doesn't get saved to my history, and how do I know it's actually on?**

You want an incognito chat, a temporary conversation that stays out of your chat history and Claude's memory. Start a new chat outside of a project and look for the ghost icon in the upper right corner of the screen. Click it to enable incognito mode, then begin the conversation. Two signs confirm that it's active: a black border around the interface and an "Incognito chat" label in the upper left corner. If there is no ghost icon, check whether you're inside a project, because incognito mode is currently unavailable there.